A bakery owner paid a handyman a few hundred dollars recorded in her books and a few hundred more through a payment app. Each amount looks too small to report, and she assumes she can skip him. The year-end 1099 example in the tax-season-organizer skill, in Anthropic's Small Business plugin, shows why that assumption can fail: it applies the USD 600 threshold to a contractor's combined total across payment sources.

The sample contractor is Bob Nguyen, in tax year 2024. QuickBooks shows USD 550 and PayPal shows USD 480, each under USD 600. Added together they come to USD 1,030, so the example notes "Combined > USD 600; flagged" and marks him as requiring a 1099-NEC, the contractor form. He also has no W-9 on file, so one must be collected. The finished list is marked for accountant review and is not tax advice.